`run_payroll` is the Gusto tool that the payroll-prep skill in Anthropic's small-business plugin tells Claude to leave alone, describing it as the owner's button. The owner submits payroll in Gusto and in QuickBooks Payroll alike. The skill says the QuickBooks Payroll connector holds the reads (roster, rates, schedules, readiness, last run) and no run-staging write, so the outcome there is a validated run sheet that the owner keys in.